**Scheduled shortcuts on Team and Enterprise plans**

Scheduled shortcuts are saved prompts in the Claude in Chrome extension that were set to run on a schedule. On Team and Enterprise plans, any shortcut already scheduled in the extension keeps running. New ones can also still be scheduled on those plans, provided the user works in the classic side panel, the older experience that precedes the side panel running as a Claude Cowork session.